One identity token for two destinations looked tidy to the developer of a smart-home voice routine builder: the same token would be accepted by the Claude API and by a device-control backend.

With Idira Secure Workload Access (SWA) and Workload Identity Federation, that shortcut carries a risk. The token is a JWT-SVID, and its audience says whom it is meant for. If it lists the device backend alongside Anthropic, that backend could present the token to Anthropic. Request the token used for Claude with only the Anthropic audience, for example in spiffe-helper's `helper.conf`:

```text
jwt_svids = [{
    jwt_audience       = "https://api.anthropic.com"
    jwt_svid_file_name = "token"
}]
```

Dropping `audience` from the federation rule doesn't switch the check off. A rule without that field still checks for `https://api.anthropic.com`.